An account executive notices that a longtime customer's design team has started using a product that only its engineers used before. He wants to propose more seats and wonders how to frame the request.

In the Common Room plugin, which connects Claude to Common Room's MCP server, the call-prep skill's call-types guide calls this an Expansion conversation. The goal is to identify and close an upsell, a cross-sell or a seat expansion.

The guide advises identifying the product areas with the highest recent adoption, along with emerging teams or use cases; the design team would count as one. In the conversation itself, he leads with usage data that demonstrates value already delivered. He then presents the expansion "as a natural next step tied to their business outcomes," so the proposal rests on results that the customer cares about.